Test results and referral letters buried in an inbox can be imported through a Gmail connection, which a Claude customer case study described as newly available. Other inputs include uploaded medical history, records, diagnoses and medications, plus data from wearables and connected devices where available. Direct links to health systems' electronic records were then in development. The user decides which of this health data to share with Juno, an AI assistant for people with chronic illness.